Jumping to the place where a Rust item is defined, finding all references to it, getting intelligent code completion, and seeing real-time diagnostics from rustc and clippy are all available in Claude Code through one marketplace plugin. Its listing describes these as IDE-quality features, and the plugin that supplies them is Rust Analyzer LSP, an integration of the official Rust language server.